**We only route requests to Claude as a gateway. Are user profiles meant for us?**

We don't have an app of our own, we pass customers' traffic along. Our engineers also call the Claude API for internal tooling.

**Answer:** Your gateway traffic is in scope. User profiles, which let Anthropic tell one customer's requests apart from yours and from other customers', are meant for anyone who offers Claude in a product or service to people outside their company. Gateways, routers and resellers are all included.

The internal tooling is different: user profiles are not needed for your organization's own usage.

Whether profiles are strictly required for your customers depends on who the requests are for. If Anthropic hasn't told you that your platform needs them, ask your account team.